**Telling the authorization server which MCP server and which scope**

To issue a token, an authorization server needs to learn the target MCP server and the access being requested. A self-hosted Claude Managed Agents deployment supplies the first in the `resource` parameter and the second in `scope`; if the latter is missing, the agent gets checked against the authorization server's own default. Both accompany a signed JWT, the workload authorization grant, under the grant type defined in RFC 7523, known as the JWT bearer grant type.